**In the delete-membership response I see values beginning `svac_` and `wrkspc_`. Which is which?**

Those are tagged IDs, where the prefix tells you the kind of object. In the response of the Claude API's Delete Service Account Workspace Member endpoint (`DELETE /v1/organizations/workspaces/{workspace_id}/service_accounts/{service_account_id}`), `service_account_id` holds a tagged service account ID of the form `svac_...`, and `workspace_id` holds a tagged workspace ID of the form `wrkspc_...`.

Both values are the IDs that were named in the delete request, returned next to `type: "service_account_workspace_member_deleted"`. You can use them to match a response to its request. They appear on a no-op as well, such as a delete against the implicit default-workspace membership, which persists despite the 200.